**Porting note: Claude Tag Bundle fields across SDK languages**

Teams that move Claude Tag API code between SDKs meet three Bundle fields whose spelling changes. The API is a beta that only Claude Enterprise organizations can use.

| Field | C# and Go | Java and PHP | Purpose |
| --- | --- | --- | --- |
| `instructions` | `Instructions` | `instructions` | Bundle instructions, sent to Update Bundle |
| `repositories` | `Repositories` | `repositories` | Write access list |
| `read_only_repositories` | `ReadOnlyRepositories` | `readOnlyRepositories` | Read-only list |

The server's rules stay the same in every language, but two habits may not survive a port.

**Clearing with null.** A `null` value clears a Bundle's instructions only if it reaches the JSON body. Some clients leave such a field out, and an absent field means "change nothing." Switch to an empty string, which also clears.

**Measuring length.** The cap is 10,000 bytes of UTF-8, and anything longer gets `400`. Confirm that the new language's length check counts encoded UTF-8 bytes, not characters. The API doesn't trim, so stray white space around the text is stored with it.

Carry the entry validation over for each list separately:

* The write access list takes `owner/repo`, `owner/*`, `host/owner/repo`, and `host/owner/*`. The owner is a GitHub organization, and the host is a GitHub Enterprise host. `github.com` isn't a valid host segment.
* The read-only list takes `owner/repo` alone, meaning a single repository on github.com. Wildcards and Enterprise-hosted repositories have no place in it.

If the tool displays entries, label wildcards as open-ended. They grant write access to each repository that the GitHub App reaches in the organization, now or later.